A team that wants its agent traffic to go through GCP Vertex AI, AWS Bedrock, Microsoft Foundry, or its own gateway changes one setting per runtime path in Claude Commerce Agents, Anthropic's commerce-agents repository. Left alone, the code talks to the Anthropic API. The same instructions hold whether the team runs the customer-facing shopping agent or the back-office merchant agent. Where the deployment examples show shopping names, a merchant deployment swaps in `MerchantAgent`, `merchant_agent_sdk`, and `merchant-agent/managed-agents/` as direct one-for-one replacements.